The Claude Platform on AWS bills customers through a single AWS invoice. According to Anthropic's May 11, 2026 announcement, that invoice fully retires against the customer's existing commitments, which Anthropic calls commitment retirement. Billing is one of three AWS-run elements named for the service, alongside authentication through AWS IAM and audit logging through CloudTrail.